The Better Stack plugin for Claude lists more than its incident, dashboard, chart and monitor tools. Its page in the Claude plugin marketplace also names `application`, `applications`, `create_application`, `clusters`, `create_cloud_connection` and `change_team_member_role`. These six tools sit in the same list as the others, within a plugin described as observability for AI agents.